# How to Document a Component with /design-system

The design-system skill in the Design plugin, from Anthropic's knowledge-work-plugins repository, has three modes, and its argument hint is "[audit | document | extend] <component or system>". The `audit` mode runs a full system audit and `extend [pattern]` designs a new component or pattern. These steps use the remaining mode.

**1. Invoke it with a component name.**

```
/design-system document [component]
```

**2. Let any connected tools supply material.** When a design tool is connected, the skill directs Claude to pull component properties and layer structure for the documentation. The same connector lets it audit naming, variants and token usage directly in Figma. When a knowledge base is connected, Claude is directed to search for existing component documentation and usage guidelines.

**3. Check the descriptive parts.** The template begins with what the component is and when to use it. A variants table says when each variant applies, with primary for main actions and secondary for supporting actions as its placeholders. A props table lists property, type, default and description.

**4. Review the five states.** Default, hover, active, disabled and loading each get a visual and a behavior entry. Disabled is marked "Non-interactive".

**5. Confirm the accessibility block.** It has three items, the same three that the extend template uses:

```markdown
### Accessibility
- **Role**: [ARIA role]
- **Keyboard**: [Tab, Enter, Escape behavior]
- **Screen reader**: [Announced as...]
```

**6. Read the closing parts.** A do's and don'ts table pairs best practices with anti-patterns, and a framework-appropriate code example ends the page.

**7. Publish.** With a knowledge base connected, the skill also tells Claude to publish the updated documentation to the team's wiki.